`env` values in Claude Code's project settings (`.claude/settings.json`) and local settings (`.claude/settings.local.json`) take effect after you trust the workspace. In non-interactive `-p` mode, which skips the trust dialog, they take effect at startup instead. Once a local session is running, Claude Code reapplies these values when a saved change alters the merged `env`, the combined environment block from all settings files. Variables that Claude Code classifies as safe are an exception to the wait for trust and load at startup.